A streamed Claude API response can contain more output than one `max_tokens` value suggests when several models take turns, because the cap applies to each model's run separately. The runs are independent in their settings too. A value on the first list entry has no effect on the second, which builds on the original request. Fields such as `system`, `messages`, `tool_choice` and `tools` are passed along as sent. These per-model runs are called attempts in server-side fallback (the beta `fallbacks` field).